A developer with update rights on an agent in self-hosted Claude Managed Agents may find that they can't resume it. Those rights normally allow both pausing and resuming, so the source of the pause is the thing to check. If risk detection (the review of sessions for risky acts) stopped the agent, or an administrator did, update rights aren't enough. Resuming it then takes an administrator.